The Text Editor Tool differs from a custom Claude tool in how much the developer writes. A custom tool such as `get_current_datetime` or `set_reminder` has two halves: a JSON schema that tells Claude about the tool, and a function that does the work. The developer authors both. For the Text Editor Tool, the schema half is already part of Claude, which knows how to request editor operations. Only the second half is left, namely the functions that handle requests to view, edit or create files.